**Q: Suppose someone plants malicious instructions in a file my review agent reads. If the agent is read-only, am I done worrying?**

Read-only tools help, but the reply still needs care. The Claude Cookbook scheduled repository reviewer (Claude Agent SDK, Python) restricts the session to three tools:

```python
tools=["Read", "Glob", "Grep"],
```

With that list the session has no shell and no network tool, which protects against prompt injection, meaning instructions hidden in content the agent reads. Content the reviewer reads has nowhere to go but the reply itself. The reply is therefore the channel to watch. The recipe's notebook checks replies against an answer key, and the recipe gives `review.log`, the job's log file, the same handling as the repository being reviewed.